A biotech firm's weekly activity email ranks Claude projects by conversation count. One busy project has shown exactly 5,000 for three weeks, and the developer suspects a stale cache.

A ceiling is the likelier cause. In the Claude Compliance API (Claude Enterprise organizations only), a project in the new projects experience, one ongoing conversation where Claude coordinates related work, holds remote sessions instead of chats. Claude runs the project's work in those sessions. The project's `chats_count` field keeps its name but counts the sessions, up to 5,000.

The email job should check `is_coordinated` before labeling the number. When it is `true`, the figure should read as sessions, and 5,000 is the highest value it can show, so the real total may be larger. When it is `false`, the project is a classic one that bundles chats. Reading projects takes a Compliance Access Key with `read:compliance_user_data`.